**A file upload that names its workspace in a header and its region in the host**

One form of the Claude file upload request puts an AWS region into the hostname and sends the workspace ID as a header rather than in the URL path. It draws on three environment variables: `AWS_REGION`, `ANTHROPIC_AWS_API_KEY` and `ANTHROPIC_AWS_WORKSPACE_ID`. This is the curl example for uploading on Claude Platform on AWS, and the header carrying the workspace is `anthropic-workspace-id`:

```bash
curl https://aws-external-anthropic.$AWS_REGION.api.aws/v1/files \
    -H 'Content-Type: multipart/form-data' \
    -H 'anthropic-version: 2026-10-21' \
    -H "Authorization: Bearer $ANTHROPIC_AWS_API_KEY" \
    -H "anthropic-workspace-id: $ANTHROPIC_AWS_WORKSPACE_ID" \
    -F 'file=@/path/to/file'
```